**Claude Code subagent file format**

A Claude Code subagent file has two parts. YAML frontmatter between `---` markers at the top holds metadata and configuration. The Markdown after the closing `---` becomes the system prompt that guides the subagent's behavior. Here is `.claude/agents/code-reviewer.md`, a project subagent that reviews code:

```markdown
---
name: code-reviewer
description: Reviews code for quality and best practices
tools: Read, Glob, Grep
model: sonnet
---

You are a code reviewer. When invoked, analyze the code and provide
specific, actionable feedback on quality, security, and best practices.
```